**Claude Code refuses to move my session to the background. How do I avoid losing the conversation?**

*I tried to background a long session and got "Can't move to the background. This session isn't fully saved to disk". I really don't want to lose hours of work!*

Secure a copy first, then repair the cause. The message points to failing writes of the transcript, the saved record of the conversation on disk. Work through these steps in order:

1. Run `/export` to keep a copy of the conversation.
2. Fix the failing transcript writes.
3. Run `/compact` to save a summary of the conversation.
4. Move the session to the background.

The two commands do different jobs in Claude Code: `/export` gives you a copy of the conversation, while `/compact` saves a summary of it.